Before a rollout meeting, a legal operations manager at a hospital supplier wants a checklist of every kind of software that her team's new assistant can be hooked up to, so she can match each kind to what the company runs.

The Legal Productivity Plugin in Anthropic's knowledge-work-plugins repository uses nine connector categories. Each has a placeholder that stands, in the plugin's files, for whatever tool the user connects in that category:

- Calendar: `~~calendar`
- Chat: `~~chat`
- Cloud storage: `~~cloud storage`
- CLM: `~~CLM`
- CRM: `~~CRM`
- Email: `~~email`
- E-signature: `~~e-signature`
- Office suite: `~~office suite`
- Project tracker: `~~project tracker`

The list is made of categories because the plugin describes its workflows that way rather than by product. Her checklist needs nine rows, with the company's own tool written beside each one.